A reviewer answering questions about business rules in the code-modernization plugin for Claude Code picks among labels, while the plugin stores short codes. Choosing Right is saved as `confirmed`. Picking Wrong, or not wanted is saved as `wrong`, and Not sure becomes `discuss`. The labels appear in the pop-up of the `modernize-review` command, and the code for each rule is written to the `verdict` field of its entry in `analysis/$system/RULE_REVIEWS.json`, where `$system` is the system's name.